`DecryptThroughS3`, on the read role of Anthropic's Enterprise Frontier Safeguards (EFS) CloudFormation template, grants `kms:Decrypt` alone on `RetentionKey`, the KMS key of the customer-held Amazon S3 bucket. Its counterparts are broader: `EncryptThroughS3` (ingest role) and `EncryptAndDecryptThroughS3` (maintenance role) grant `kms:GenerateDataKey` along with `kms:Decrypt`. All three carry this condition, so the key serves these roles only through Amazon S3:

```yaml
Condition:
  StringEquals:
    kms:ViaService: {"Fn::Sub": "s3.${AWS::Region}.${AWS::URLSuffix}"}
```